Suppose you want shorter output from Claude Fable 5 and are about to catalog every habit to avoid, from narrating comments to surveys of unused options. The catalog is unnecessary, because a compact brevity instruction is equally effective. Most other behaviors respond to concise direction too, without being enumerated one by one, which reflects the model's strong instruction following.